The `rfq-to-quote` skill in Claude for Manufacturing tells Claude not to draft a customer-facing quote, meaning no price, no lead time and no terms, in the same pass as the questions it depends on. The rule holds even when the request was "take this all the way to a quote." The skill's reasoning is that a quote built on an open question prices a guess, and once it exists it gets sent. The estimator may still quote with those questions as exclusions, but as their own call at Gate 2, the bid/no-bid confirmation, after seeing the questions, not as a default.